**Q: My command depends on a file bundled in my Claude Code plugin. Can the command confirm that the file is really there?**

It can, using the resource validation pattern from the command-development skill in the plugin-dev plugin (anthropics/claude-plugins-official). The pattern verifies that a required plugin file exists:

```markdown
Check exists: !`test -f ${CLAUDE_PLUGIN_ROOT}/path/file && echo "YES" || echo "NO"`
```

This line uses the bash-execution syntax (an exclamation mark followed by a command in backticks) to run `test -f`. The path starts from `${CLAUDE_PLUGIN_ROOT}`, the environment variable for the plugin's root. The output is `YES` if the file exists and `NO` otherwise. In the skill's `commands/build-env.md` example, the same check targets `${CLAUDE_PLUGIN_ROOT}/config/$1.json` and echoes `FOUND` or `NOT_FOUND`.